**Design taste seems impossible to put a number on. How did Mutiny decide which model made the best-looking sales materials?**

Mutiny built a two-part internal benchmark to quantify design taste when choosing a model for creative output. Part one measured tool-call accuracy. Part two, which Anthropic's case study calls the more important, was a creative evaluation in which another language model acted as judge. CTO Nikhil Mathew explained: "We take screenshots of the output and provide those to a different LLM to judge how well the user's original intent was captured and whether the output embodied the brand." The judge therefore checked two things: fidelity to what the user asked for, and fidelity to the brand.